Reading request traces, a university IT developer named Rafael notices that his Zoom integration looks up the same access token's details again and again within a few seconds. Every route repeats a check whose answer it just received.

The Zoom plugin's authorization-patterns reference, from Anthropic's knowledge-work-plugins repository, lists token caching as a best practice for this: cache token info to avoid repeated validation calls. Token info includes the scopes, or permissions, that the token carries. The reference's example code fetches and reads it like this:

```javascript
const tokenInfo = await getTokenInfo(accessToken);
const tokenScopes = tokenInfo.scope.split(' ');
```

Rafael can keep the `tokenInfo` result and reuse it for later scope checks instead of validating the token each time. The practice is meant for his own backend; the reference states that its patterns are not Zoom's internal authorization mechanisms.